A product manager at an edtech startup is tempted to ship the new automation as one tightly connected piece because it would be finished sooner. Her colleague points out that the company's plans have already changed twice this year.

Anthropic's article "Building AI agents for startups" (November 3, 2025) speaks to this tradeoff when it covers AI agents built for larger challenges. Its recommendation is "Build with modularity from the start." The reasoning is that a startup's needs will evolve, and redesigning from scratch wastes the progress already made. A modular system, built from separable parts, lets a team swap components and add capabilities without rebuilding everything. By that advice, the product manager should plan the agent in replaceable pieces at the outset, so the next change of plan doesn't mean starting over.